**Reviewers never see changes to our Claude API setup. Is there an infrastructure-as-code option, and does it cover more than agents?**

There is one: the `ant apply` command, available in `ant` CLI version 1.30.0 or later. You describe each resource in a declarative file, and the command creates or updates the matching Claude API resource so that it stays in sync with the file.

It handles six kinds of resource:

- agents
- environments
- skills
- memory stores
- deployments
- vaults (vault files need CLI 1.34.0 or later)

The files live in your repository, so an edit to a system prompt or a deployment schedule goes through the same review as your code. You run `ant apply`, approve the plan that it shows, and commit the `claude-lock.json` that it writes, so the next run updates the same resources.